**Diff review playgrounds in the playground plugin**

The playground plugin, kept in the GitHub repository anthropics/claude-plugins-official, creates interactive HTML playgrounds. A playground is a self-contained single-file explorer: controls sit on one side, a live preview sits on the other, and a prompt output carries a copy button. The user adjusts things visually, then copies the generated prompt back into Claude.

One of the playground skill's templates, `plugins/playground/skills/playground/templates/diff-review.md`, applies this pattern to code review. It is intended for playgrounds about reviewing code diffs, including git commits, pull requests and code changes, where feedback is given through interactive line-by-line commenting. A playground of this kind shows git diffs with syntax highlighting. When the user clicks a line and writes a comment, that comment becomes part of the generated prompt for code review feedback.

The template's layout has three areas. A commit header lists the hash, message and author/date. Beside it, the diff content shows files with their hunks, line numbers and +/- indicators. A prompt output panel, fixed at the bottom-right, displays all comments formatted for the prompt and has a "Copy All" button.

Five example topics accompany the template. Git commit review covers a single commit diff with line comments. Pull request review spans multiple commits with file-level and line-level comments. Code diff comparison shows code before and after refactoring. Merge conflict resolution displays both versions with annotations. Code audit is a security review with findings per line.